Google's auth package goes in alongside the Anthropic SDK when Ruby or PHP code calls Claude Models on Google Cloud (Anthropic managed), and its name is spelled differently in each ecosystem. Ruby's gem is `googleauth`, so the command is `gem install anthropic googleauth`, and the beta client to use is `Anthropic::GoogleCloudClient`. PHP's Composer package is `google/auth`, so the command is `composer require anthropic-ai/sdk google/auth`, and the beta client there is `Anthropic\GoogleCloud\Client`.